A compliance matrix, as defined by the drafting reference of the grant-rfp-writer skill in Anthropic's Small Business plugin, is the checklist a grant or proposal submission is validated against. It extracts six groups of items from the solicitation:

- Every required section, in the order the solicitation names them
- Page limits, per section and overall
- Format constraints: font, size, margins, line spacing, file type, file size
- Every required form, certification, and attachment
- Evaluation criteria with their point values
- Question deadline, submission deadline with time zone, and submission method